**Q: My Claude Code sessions message each other, and I remember they stall after roughly 20 messages until I type something. Is that still the cap?**

No, that figure is out of date. Claude Code 2.1.323 (November 12, 2026) raised two limits on messages between sessions. The number of messages each of your sessions on the same machine can send the others without a prompt from you went from about 20 to 100,000. Separately, the number that a session in the Claude Desktop Code tab can send to your other sessions before it waits for you to type again went from 20 to 100,000. Run `claude --version` to see which version you have installed.